# Design note: a client function for Delete Code Artifact

This note describes a small client function around `DELETE /v1/compliance/apps/code/artifacts/{artifact_id}` in the Claude Compliance API. The call permanently deletes a Code Artifact, so the function reports each outcome exactly as the API defines it.

**Request headers.** The endpoint takes two string headers. The function always sends `anthropic-version`. The other header, `x-api-key`, is optional, so the function does not demand a value for it from its callers.

**Return value.** On success the function returns `code_artifact_id` from the response body. The body also contains `id`, which always equals `code_artifact_id` but is deprecated in its favor, so the function ignores `id` and does not expose it to calling code.

**Error mapping.**

| Status | Meaning | Function result |
|---|---|---|
| 404 | The Artifact doesn't exist, belongs to another parent organization, or was already deleted | "not found for this caller" |
| 403 with `deletion_not_allowed` | Sent in place of the 404 when the server cannot delete in every organization that the key reaches | "deletion not allowed" |

The 404 label is deliberately cautious. An Artifact owned by a different parent organization yields the same status as a nonexistent one, so a message such as "this Artifact does not exist" could be false.

The 403 has its own result because it describes a different condition, one that concerns the organizations within reach of the API key. The function matches on the error code `deletion_not_allowed` and passes that code to the caller unchanged.